Automatic sending for held messages was added to Code in Claude Desktop v1.49585.0 (2026-09-08). Messages held after a user hit the 5-hour limit began to send on their own when the limit reset. The user kept control over them while they waited and could still edit them, cancel them, or send them early.